The Verification Portal (portal.anthropic.com) handles mixed-use organizations in a specific way when they get Enterprise Frontier Safeguards, a Claude Platform beta. An organization used both by your team and for a product that outsiders use should be marked **Customer use**. The portal can then create a separate **Internal use** organization or link an existing one, and you move internal traffic there. Created or linked, the two organizations end up connected by a link that can't be undone.